**The `cloud-platform.read-only` scope in the Claude Tag BigQuery connector**

`cloud-platform.read-only` is the only Google scope carried by the access tokens that Claude gets from the service-account key in the Claude Tag BigQuery connector. Because of it, Google refuses BigQuery API calls that create tables, delete tables or run load jobs. The scope does not decide what a query can reach. Queries still run with whatever the service account's roles allow, so the dataset roles set that boundary.